**Syncing from a repository you just cloned**

A cloned project may contain files its new owner has never opened, and some of them can pass for Claude Managed Agents definitions. A conda `environment.yml`, a Kubernetes `deployments/` folder or a Claude Code plugin all carry names that the Anthropic CLI treats as resources. They get picked up when `ant apply`, the command that syncs resource files to the Claude API, receives `.` or a folder, because it searches with no depth limit and applies every look-alike. The safer habit is to pass only the paths you wrote yourself, such as `agents/summarizer.md`.